# Two processes, one session: a timeline of stream-before-send

Watching a Claude Managed Agents session (beta) from a shell involves two runs of the Anthropic CLI, `ant`: a long-lived listener and a short-lived sender. The pattern requires `ant` 2.14.1 or later and `jq`, and `$SID` holds the session ID.

**Moment 1: the listener starts.**

```sh
exec {stream}< <(ant beta:sessions:events stream --session-id "$SID" \
  --transform '{type,text:content.#(type=="text").text,err:error.message}' --format jsonl)
sleep 1
```

It goes first because `ant beta:sessions:events stream` does not replay the past: events emitted before the stream opened are not delivered. The one-second pause gives the connection time to form.

**Moment 2: the sender delivers the kickoff**, the message that gives the agent its task.

```sh
ant beta:sessions:events send --session-id "$SID" > /dev/null <<'YAML'
events:
  - type: user.message
    content:
      - type: text
        text: Summarize the repo README
YAML
```

The request body arrives as YAML on stdin. Its `events:` list has a single `user.message`, and the prompt sits in a `text` content entry. The sender's own output is thrown away, because replies come through the listener.

**Moment 3: events arrive in reduced form.** The listener's two flags decide their shape. `--format jsonl` yields one line per event, and the GJSON transform builds three fields:

| Field | Taken from | Read with |
|---|---|---|
| `type` | the event's `type` | `jq -r .type` |
| `text` | the `text` of a `content` entry with `type=="text"` | `jq -r '.text // empty'` |
| `err` | `error.message` | `jq -r '.err // "unknown"'` |

**Moment 4: the shell reads.** A `while IFS= read -r -u "$stream" event` loop takes one line at a time and passes it to those filters, and `exec {stream}<&-` closes the descriptor afterwards.